A developer choosing a recommended model for the Claude API picks from 18 Active options. Six are Claude Opus models (4.6, 4.7, 4.8, 5, 5.5 and 5.6), four are Claude Sonnet models (4.6, 5, 5.5 and 5.6), and two are Claude Haiku models (4.5 and 5.5). Versions 5, 5.1 and 5.2 exist for both Claude Fable and Claude Mythos, adding three each, although only verified organizations can use Mythos. These five families make up the current models in the Claude Model Catalog.